On Foundry direct, where the Claude add-in calls a Microsoft Foundry resource directly, the add-in checks which models are deployed only when it connects. Claude for Outlook users pick up a new deployment by logging out and signing in again, which deletes their saved Outlook conversations, their writing style, and what Claude has learned about their writing. Each user should send a message first, choosing another model if the menu is there. If it works and they don't need the menu, they can skip the new sign-in.